Nothing is lost when a Model Context Protocol (MCP) tool returns a very long result to a Claude Managed Agents (beta) session, although the model first sees only part of it. The complete text lands in a sandbox file automatically, and the model is handed the path plus a truncated preview, so the rest remains readable. This MCP tool output handling takes effect once a result exceeds 100,000 characters, roughly 25,000 tokens.